Vocabulary, in a science plan from Anthropic's `k12-lesson-plan-creation` skill, is a reference list of the terms the lesson introduces, each with a student-friendly definition. A term is listed because a phase teaches it, anchored to something concrete such as the diagram, an analogy or what students just observed. When a student page uses a term that no phase teaches, the gap is in the lesson, not in the list. The next section, Anticipated student ideas & misconceptions, has up to 3 entries in the format What students think / Why it persists / Teacher move.